Claude model aliases, the recommended model IDs for the Claude API, write version numbers with hyphens instead of dots. Claude Opus 5.6 is therefore `claude-opus-5-6`. A whole-number version has no minor suffix, as seen in `claude-opus-5`, `claude-sonnet-5`, `claude-fable-5` and `claude-mythos-5`. This pattern describes the current models and is not a recipe for new IDs, because guessed or constructed IDs that are incorrect cause API errors.